Someone reading a spreadsheet model can learn two things from color. The text color tells whether a cell is an input, a formula or a link, and the background tells whether it belongs to a header, the data or a check. Splitting the signals this way, what by font and where by fill, is the formatting principle of the 3-statement-model skill that Anthropic publishes in its anthropics/financial-services repository.